# Worked example: redirecting a Claude Code fork mid-task

Dana has a fork drafting parser tests. A fork is a Claude Code subagent that sees its parent conversation's system prompt, tools, model, and message history, so it already knows the changes she made. She now wants it to cover empty input as well.

**Opening the transcript.** In the panel below the prompt input, Dana moves to the fork's row with `↓` and presses `Enter`. Had she pressed `x` on that row instead, the running fork would have stopped. On a fork that is no longer running, `x` dismisses the row. Now that this fork's transcript is open, `x` on its row types into the prompt, just as it does on the main session row.

**Knowing who is listening.** Her follow-up messages and any skills go to the fork. `/btw` answers from the open transcript on v2.1.314 or later. Other built-in commands are directed at the main conversation.

**Getting read early.** The fork is waiting on a long shell command. Dana writes her message and sends it with `Ctrl+Enter`. `Ctrl+X Ctrl+S` does the same, and both need v2.1.286 or later. This command can move to the background, so it moves there and keeps running while the fork reads her instruction. A subagent the fork was waiting on would be handled the same way. If the fork had been writing a response, or waiting on work that can't move to the background, it would have continued and read the message once that finished.

**Returning.** `Esc` puts focus back on the prompt input. The fork's tool calls never enter the main conversation, and Dana receives only its final result there.